Verifying an answer in seconds, without searching through the PDF, is a benefit that CiteLLM claims for its interactive viewer. The mechanism is a click: the user clicks any answer and is taken to the place in the document where that answer's source appears. CiteLLM is a connector that can be added to Claude from the Claude marketplace on claude.com.